Pull-based integration connects a Claude ticket router to a support system through scheduled retrieval. Your code pulls the latest tickets from the support ticket system according to a given schedule, and it routes them at pull time. The schedule sets when routing happens. This differs from push-based integration, where the ticket system triggers your code by sending a webhook event.